During code review, tech lead Amara notices that two teammates wrote the video settings for a Zoom diagnostics page differently. Each copied from a different place, and each insists their spelling is right.

Both spellings do appear. The Probe SDK validation notes in the partner-built Zoom plugin for Claude (anthropics/knowledge-work-plugins) record this as doc snippet drift, a mismatch between documentation examples and other material. Some Zoom Probe SDK docs use the video options key `type`, while the reference and the `zoom/probesdk-web` sample prefer `rendererType`.

The notes' recommendation is: "Normalize renderer options through a shared utility in your app." Amara can ask the team to build renderer options in one shared utility instead of writing the key separately in each file, knowing that `rendererType` is the name the reference and sample prefer.